Thirteen of this connector's 18 tool names begin with `get_`: `get_connector_authorization_url`, `get_connector_connect_info`, `get_connectors`, `get_current_user`, `get_custom_fields`, `get_data`, `get_destination_setup_info`, `get_destination_tasks`, `get_destinations`, `get_fields`, `get_options`, `get_subscription_url` and `get_windsor_login_url`. Two begin with `create_`: `create_custom_field` and `create_destination_task`. The remaining three are `contact_windsor`, `execute_action` and `list_actions`. Together they make up the tool list of Windsor.ai for Social Media, the organic social connector in the Claude marketplace.